**Q: Hi! I've got a Model Context Protocol proposal drafted, but no maintainer has agreed to back it yet. Do I leave the sponsor line empty? And what link goes under PR?**

A: Write "None" rather than leaving it blank. Under SEP-1850, the MCP process proposal created 2025-11-20, the `Sponsor` field of a SEP (a proposal file) holds either the sponsor's `@github-username` or "None" while you're still looking. A sponsor is a Core Maintainer or Maintainer who champions your SEP through review.

The `PR` field points to the pull request, with its number at the end:

```markdown
- **Sponsor**: None
- **PR**: https://github.com/modelcontextprotocol/specification/pull/{NUMBER}
```

These rules are as accepted in SEP-1850, which is Final and preserved as a historical record; it doesn't capture later process changes.